**Getting Claude's final answer from a tool result in Python**

Two things must reach the Claude API for Claude to turn a tool's output into its final reply. One is the whole history: the user's question, Claude's tool request and the tool result. The other is the schema of the tool, sent again although no new call is expected. The history goes in `messages`, the schema goes in `tools`, and both are passed with `model` and `max_tokens` to `client.messages.create`.

```python
client.messages.create(model=model, max_tokens=1000, messages=messages, tools=[get_current_datetime_schema])
```